**Got a 400 saying the model "does not support async tools." Do I have to switch models?**

No, although switching to a model that supports async tools is one fix. The Claude Messages API returns this error when the request has the wait tool, a running result, or a late result (a result that follows an earlier one for the same call), and the model can't handle them.

To keep your model, make the async calls ordinary. End each running call, replace each call's first result in `messages` with one final result, and delete the late results and any `user` message left empty. If `messages` then end with Claude's response, add a `user` message. Finally, remove the wait tool from `tools`, plus any `tool_addition` or `tool_removal` block that refers to it.